`count_tokens` in Anthropic's Python SDK is invoked as `client.messages.count_tokens(...)` on an `anthropic.Anthropic()` client. It takes arguments such as `model`, `system`, `tools` and `messages`, and `response.json()` shows one estimated total under `input_tokens`. With `claude-opus-5-6`, a short system prompt and a greeting, the total is 14.

```python
import anthropic

client = anthropic.Anthropic()

response = client.messages.count_tokens(
    model="claude-opus-5-6",
    system="You are a scientist",
    messages=[{"role": "user", "content": "Hello, Claude"}],
)

print(response.json())
```

```json
{ "input_tokens": 14 }
```